A trial upgrade at a genealogy website fails at the database step, though the same settings have served its record-transcribing agents for months on release 0.17.0. The developer wants to know what the newer release is stricter about.

Upgrading self-hosted Claude Managed Agents from 0.17.0 or earlier adds two cases in which the migration or the server fails:

- **The migration goes through a pooler in transaction mode.** Give it a direct connection. On Kubernetes, set `migrate.database.url` in the server values file. On Docker Compose, set `store.migrate_database_url`.
- **The connection strings reach different databases.** If `store.control_database_url` or `store.listen_database_url` is set, point it at the same database as `store.database_url`.

These two checks come on top of the connection string rules for host, ports, username, password and TLS, which apply whichever release you upgrade from.